Felix, a junior engineer at a fintech shop, keeps a personal spreadsheet of sandbox chart settings pieced together from teammates' old configs. Today Helm rejected his values file, and he notices he typed `image.regsitry` where he meant the registry setting.

The rejection came from the chart doing its job. The cma-sandboxes Helm chart, from the Kubernetes recipe in the anthropics/anthropic-cli repository, includes `values.schema.json`, a schema that refuses a misspelled key. Correcting the spelling to `image.registry` resolves that complaint.

His spreadsheet is also redundant. The chart's own `values.yaml` documents every setting, so that is where to look up the exact name and purpose of a key such as `environment.secretName`, `egress.clusterCIDRs` or `gke.sandboxAPIVersion`. For a complete starting point, the `examples/` directory has one worked values file per platform that Felix can copy and adapt.